A one-turn question for `claude-opus-5-6` needs only a small JSON document when it is sent to the Claude Messages API over raw HTTP without streaming. The question becomes an object whose `role` is `user` and whose `content` is the text, and that object sits in an array. Next to the array go the model identifier and a token limit. The keys for these pieces are `messages`, `model` and `max_tokens`, and cURL sends the whole document with `-d`.

```json
{"model": "claude-opus-5-6", "max_tokens": 16000, "messages": [{"role": "user", "content": "How many moons does Mars have?"}]}
```